**What ID do I pass to fetch my organization's compliance settings in the Anthropic Python SDK?**

None. `client.organization.compliance_settings.retrieve()` takes no arguments, and its request, GET /v1/organizations/compliance_settings, has no ID in the path. To change the settings, call `client.organization.compliance_settings.update(**params)`, which sends a POST to that same path. It needs no ID either, only the request parameters.

```python
# client is an Anthropic Python SDK client; params holds the request parameters
settings = client.organization.compliance_settings.retrieve()
settings = client.organization.compliance_settings.update(**params)
```

Both methods return the same type, `OrganizationComplianceSettings`, so code that handles the result of the read can handle the result of the update as well.